**Q: If I remember right, routing counts as one of the advanced workflows in the Building Effective Agents Cookbook. Correct?**

Not quite. The Building Effective Agents Cookbook in `anthropics/claude-cookbooks` lists exactly two entries under Advanced Workflows: Orchestrator-Subagents and Evaluator-Optimizer. Routing belongs to the other category, Basic Building Blocks, alongside Prompt Chaining and Multi-LLM Parallelization. If you are looking through the cookbook's Jupyter notebooks in `patterns/agents`, note a small difference in naming: the workflow list says Orchestrator-Subagents, while the notebook list has an Orchestrator-Workers Workflow in `orchestrator_workers.ipynb`. Evaluator-Optimizer keeps its name, appearing as the Evaluator-Optimizer Workflow in `evaluator_optimizer.ipynb`.